**Events that call for reconnecting a customer**

After a database restore wiped some stored credentials, the operations engineer for a library cataloging tool is writing a runbook. She wants to know which events, besides a failed refresh, mean asking a library to connect again.

In Claude Platform OAuth Linked billing (beta), a connection has a refresh token when the customer approved `offline_access`. For those connections, link the customer again when:

* the refresh token was lost, as in her restore;
* the refresh token leaked;
* the response from the code exchange was lost;
* the refresh token is nearing its 1-year expiry;
* the app's operator service account changed and you use this customer's OAuth tokens.

The last case applies only when both conditions hold. In each case, she unlinks the library if its profile shows **Linked**, has it approve again with the same profile and scope, and replaces the stored `connection_id` and tokens.